On Microsoft Foundry, the models that can return a classifier refusal (a Messages API response whose `stop_reason` is `refusal`) depend on the hosting option. One option lists 12 of them, with Available status: Claude Haiku 5.5, Claude Sonnet 5.5 and 5.6, Claude Opus 5, 5.5 and 5.6, Claude Fable 5, 5.1 and 5.2, and Claude Mythos 5, 5.1 and 5.2. This is the list for Microsoft Foundry (hosted on Anthropic).